**Our nightly job fires at 00:05 UTC to grab yesterday's costs with a tenant usage key, and it keeps failing with `day_not_settled`. I figured yesterday was available the moment midnight passed?**

It isn't available until an hour later. In Claude for Government, a tenant usage key (a beta key that reads usage and estimated cost across organizations through the Analytics API) can read yesterday only from 01:00 UTC today. Before then, a range that covers that day returns a 400 error with the code `day_not_settled`. You have two fixes. Send the request again after 01:00 UTC, which for a scheduled job means moving its start time. Or end the range before the day that the error message names.